**Using AWS credentials to create a memory store**

An AWS access key ID, secret access key and session token can authenticate the creation of a memory store, a container for agent memories. In curl, `--aws-sigv4` and `--user` handle the SigV4 signature, while headers carry the token, the workspace ID, the API version and the mandatory beta value:

```bash
curl https://aws-external-anthropic.$AWS_REGION.api.aws/v1/memory_stores \
    -H 'Content-Type: application/json' \
    -H 'anthropic-version: 2026-10-21' \
    -H 'anthropic-beta: agent-memory-2026-07-22' \
    --aws-sigv4 "aws:amz:$AWS_REGION:aws-external-anthropic" \
    --user "$AWS_ACCESS_KEY_ID:$AWS_SECRET_ACCESS_KEY" \
    -H "x-amz-security-token: $AWS_SESSION_TOKEN" \
    -H "anthropic-workspace-id: $ANTHROPIC_AWS_WORKSPACE_ID" \
    -d '{
          "name": "x"
        }'
```

This is the form that the beta `POST /v1/memory_stores` call takes on Claude Platform on AWS.